`auth_token` on `AsyncAnthropic` and `environment_key` on `EnvironmentWorker` both receive the environment key in this Python self-hosted sandbox worker for Claude Managed Agents (beta). That key authorizes posting custom tool results. The worker additionally takes `environment_id`, `workdir` (which must already exist) and `tools`, and awaiting `.run()` starts it. `get_order_status` stands for your custom tool function.

```python
environment_key = os.environ["ANTHROPIC_ENVIRONMENT_KEY"]
environment_id = os.environ["ANTHROPIC_ENVIRONMENT_ID"]
async with AsyncAnthropic(auth_token=environment_key) as client:
    await EnvironmentWorker(
        client,
        environment_id=environment_id,
        environment_key=environment_key,
        workdir="/workspace",
        tools=lambda env: [*beta_agent_toolset_20260401(env), get_order_status],
    ).run()
```